Say your customers are already covered, and you manage only the organization where your own staff use Claude. You still need a link first, and you can't create it alone: ask a colleague who is an admin of the organization carrying customer traffic and of each organization linked to it. After that person links the organizations, you can configure Enterprise Frontier Safeguards (EFS), a beta feature, yourself in the Claude Console.